The Claude API advisor tool (beta) divides work unevenly between its two models. The executor, which is the faster and lower-cost model named at the top level of the request, produces most of the tokens. The advisor, which is the higher-intelligence model named inside the tool definition, is consulted for planning. Its contribution is strategic guidance delivered mid-generation, while the bulk of the output comes from the executor.